Someone working at a shell prompt who wants to try a Claude API request interactively, or to place such a request in a shell script, can use an official Anthropic command-line tool. It provides typed flags and response transforms. The command is `ant`, and its releases are published from `github.com/anthropics/anthropic-cli`. It is separate from Anthropic's language-specific client SDKs, which form a different category of tooling.